**Worked example: three browser actions in a Python driver**

A driver for Claude's browser use tool implements actions as methods. With the Anthropic Python SDK's browser toolset (beta), the methods below belong to a subclass of `BetaAbstractBrowserToolset20260801`. The attribute `self.backend` is the developer's wrapper around an automation library.

```python
def navigate(
    self, context: BetaToolsetCallContext, input: BetaBrowserNavigateInput
) -> BetaBrowserNavigateResult:
    page = self.backend.goto(input.url, input.tab_id)
    return BetaBrowserNavigateResult(
        url=page.url, status=page.status, title=page.title
    )

def screenshot(
    self, context: BetaToolsetCallContext, input: BetaBrowserScreenshotInput
) -> BetaScreenshotResult:
    data = self.backend.png_base64(input.tab_id)
    return BetaScreenshotResult(data=data, media_type="image/png")

def left_click(
    self, context: BetaToolsetCallContext, input: BetaBrowserLeftClickInput
) -> None:
    self.backend.click(input.target, input.tab_id)
```

Suppose a `navigate` call arrives with `input.url` set to `example.com`. The SDK passes the URL as Claude wrote it, without a scheme, so this backend's `goto` adds `https://`. The same field can instead hold `"back"`, `"forward"`, or `"reload"`; any actual URL has already been allowed by the URL policy, the function you configure to vet `navigate` URLs. The input also has a `tab_id`, and the method reports `url`, `status`, and `title` in its result.

Next comes a `screenshot` call. Its input gives the `tab_id`, and the method returns base64 image data with `media_type="image/png"`.

Finally, a `left_click` call supplies a `target` and a `tab_id`. The method performs the click and returns `None`. No confirmation value is needed from the driver, because the result Claude reads is "Clicked."